When Anthropic keeps a customer's content past the standard retention window, an organization with Access Transparency gets a record even if no person started the action. Access Transparency otherwise reports human views by Anthropic personnel, and preservation is the single case in which an automated safety pipeline can cause an event. Human-initiated and automated preservations both appear on the Compliance API Activity Feed under the same type, `cmek_preserve`.